**`connector_requests.requesters.list` (Anthropic Python SDK, beta)**

`client.beta.organization.connector_requests.requesters.list(directory_connector_id, **params)` lists the requesters of one connector request in an organization. The method belongs to the beta namespace of the Anthropic Python SDK, identifies the request by `directory_connector_id`, and calls GET /v1/organizations/connector_requests/{directory_connector_id}/requesters. What it returns is a `SyncPageCursor[BetaConnectorRequestRequester]`, a page whose items are `BetaConnectorRequestRequester` objects. The variable `client` in the snippet is the SDK client.

```python
requesters = client.beta.organization.connector_requests.requesters.list(
    directory_connector_id
)
```